The operations crew at a ski resort booking company keeps every backend in one cloud account that it monitors closely. A developer there wants a Claude agent that tidies up lift-pass records, and the crew would like the agent's machinery to live alongside everything else.

Self-hosted Claude Managed Agents fits this setup. It is Managed Agents running on your own infrastructure, which can be a cloud account like this one or an on-premise data center. The company hosts two things: the service (the API, the agent loop, and the storage for agents, sessions, and session history) and the sandboxes where the agent's tools run. The model is the part it does not host, because inference runs at Anthropic or at a provider the company chooses.

Access has to be requested, so the developer's first step is to contact the company's Anthropic account team.